**Release gate: four sign-offs for a legal summarization service on the Claude API**

A team about to put Claude-generated legal summaries into production can assign each of these questions to an owner and hold the launch until all four are answered.

**Engineering lead: has the prompt been shown to be ready?**
Prompts often need testing and optimization before they are fit for production. Evidence should come from a systematic process that mixes quantitative and qualitative methods. A strong empirical evaluation, built on the success criteria the team defined, is what allows the prompt to be optimized.

**Legal reviewer: who has judged the output?**
One available judge is a large language model such as Claude, scoring each summary against a rubric. The team can shape that rubric to its needs, with factors such as accuracy, completeness and coherence. Legal experts are the other judge. Their review is expensive and slow at scale, so it is often limited to a few summaries as a validation check before deployment.

**Counsel: do readers know what they are reading?**
An error in a summary could create legal liability for the organization or its clients. Disclaimers or legal notices should state that AI generated the summaries and that legal professionals should review them.

**Operations: can the pipeline take in the real workload?**
Two things need confirming. First, text extraction has to convert every file format the service expects, which might include PDFs, Word documents and text files. Second, throughput has to suit the collection's size. Claude might need up to a minute for one long document with a large number of tokens, so big collections may call for parallel API calls, up to the maximum that Anthropic's rate limits allow.